**Q: Can Claude poke holes in our investment thesis before we present it?**

Yes. Anthropic's guide "The AI investment firm" says that before a pitch or an investment-committee meeting, Claude can follow a red-team skill to argue the bear case against the team's own thesis. Red-teaming here means deliberately taking the opposing side, and the bear case is the negative view of the investment. The guide lists this under conducting deep research, diligence and red-teaming, the same use case in which an agent breaks open questions into subquestions and returns a cited report or a diligence checklist with findings.